**Python SDK v1.0 and its migration guide**

Python SDK v1.0 for the Claude API was released on August 20, 2026 and required Python 3.10 or later. It removed long-deprecated surface, including the legacy Text Completions API, the `temperature`, `top_p`, and `top_k` parameters on Messages methods, and the tool runner's client-side `compaction_control`. These were examples of the removals and not the entire list. Every change was covered, with before-and-after snippets, in the v1 migration guide in the `anthropic-sdk-python` repository.